Switching from the claude.ai analytics dashboard to the Claude Enterprise Analytics API won't recover a custom skill's name, because both show a placeholder for custom skills and custom plugins. Both also hide custom connector names and omit chat usage from skill and connector figures, counting chat in the unified Claude experience (chat and Cowork combined) as chat. These limits hold when the Claude Enterprise organization uses a customer-managed encryption key (CMEK).